**I run a high-volume pipeline, and my habit has always been to kill thinking whenever I need cheaper calls. Still the right move on Claude Opus 5?**

Change the habit and turn effort down instead. On Claude Opus 5, for most tasks, thinking enabled at `low` effort performs better than thinking disabled at similar cost.

Disabling thinking also has side effects. Two artifacts can occasionally show up in the visible output of Claude Opus 5: tool calls written as plain text, which never run, and internal XML tags such as `<thinking>`. Keeping thinking enabled and managing token cost through lower effort levels is the primary mitigation for both. Thinking is on by default on Claude Opus 5, so in practice you drop the `thinking: {"type": "disabled"}` setting and choose a lower effort.